**Auto mode setting in Claude for Government**

**Auto mode** is a setting under Integrations on the Claude for Government admin portal's **Config** page. It controls whether members can switch to Auto mode in Claude Code and Claude Desktop, and its default is **Blocked**. The setting takes effect once the agency has the **Claude Code** section on the Config page. While Claude Code is in early access, that section appears when the agency has access.